Consider a change that touches a backend repository and a frontend repository on GitHub at once. Claude Managed Agents can accommodate this, since it supports mounting multiple repositories. If the token has to be replaced later, token rotation is available. The resource behind both capabilities is named `github_repository`, spelled in lowercase with an underscore.